**Failed hooks with `"shell": "powershell"` (Claude Desktop, third-party deployments)**

`PreToolUse` and `PermissionRequest` hooks that set `"shell": "powershell"` got new failure behavior in Claude Desktop v4.29.0 (2026-10-27), for third-party deployments. On PCs without Git for Windows, a failed hook of this kind was changed to block the call. Two exceptions apply: the hook sets `args`, or it sets `"onFailure": "continue"`. If the hook was written for Bash, remove `shell`, add `"onFailure": "block"` to keep blocking, install Git, and reopen Claude.